**An `assistant` message with empty `content`: keep it**

Dropping an empty message from your saved conversation looks harmless, but one case calls for keeping it. On a Claude API message thread that uses the Resumable Messages beta, a turn can end without a single complete block. If you leave that turn unresumed, retain its `assistant` message, empty `content` included. Your own copy of the conversation and complete blocks is needed because the token, which you hold, outlives by far the server storage where the thread keeps those blocks.